**`wrangler.jsonc` for the Workers MCP template**

`wrangler.jsonc` is the configuration file that the Cloudflare Workers MCP (Model Context Protocol) template ships. As shown in Anthropic's `build-mcp-server` skill, it sets `main` to `src/index.ts`, `compatibility_date` to `2025-03-10` and `compatibility_flags` to `["nodejs_compat"]`. It also declares one migration, tagged `v1`, and one Durable Object binding that gives class `MyMCP` the name `MCP_OBJECT`.

```jsonc
{
  "name": "my-mcp-server",
  "main": "src/index.ts",
  "compatibility_date": "2025-03-10",
  "compatibility_flags": ["nodejs_compat"],
  "migrations": [{ "new_sqlite_classes": ["MyMCP"], "tag": "v1" }],
  "durable_objects": {
    "bindings": [{ "class_name": "MyMCP", "name": "MCP_OBJECT" }]
  }
}
```